**Q: With Claude Opus 5.5, I assume it's still best to feed a big project in one small instruction at a time?**

Anthropic advises the opposite. Its November 12, 2026 guidance on using Claude Opus 5.5 for knowledge work says to state what done looks like in your first message. That message should cover three things: your goal, the finished output you want, and the points at which Claude should stop and ask you. The reason Anthropic gives is that Opus 5.5 carries long, multipart work through to the end better than Opus 5 did. For a research memo, for example, the opening message would describe the question, the memo you expect back, and when you want to be consulted.